A billing clerk at a subscription software company spends most mornings looking up invoices and issuing refunds for customers who write in. An assistant that only talks would not save him time, yet he is uneasy about money leaving the account with nobody checking.

Chatbase, a customer support platform that uses Claude, goes beyond simple chat by integrating with business systems through APIs, which lets its AI agents take direct actions. Through the Stripe integration, agents can check order status, check invoices and process refunds. Human oversight is available as an option for sensitive operations. The clerk's company could therefore let an agent handle invoice lookups and choose to keep a person in the loop for refunds.